**The `code_execution_tool_result` block**

In the beta Messages API of the Claude API, `code_execution_tool_result` is an input block with required `content` and `tool_use_id` fields and an optional `cache_control`. Its `content` is one of three objects: a `code_execution_result`, an `encrypted_code_execution_result`, or a `code_execution_tool_result_error`. The error object's `error_code` is `invalid_tool_input`, `unavailable`, `too_many_requests` or `execution_time_exceeded`.

```json
{
  "type": "code_execution_tool_result",
  "tool_use_id": "srvtoolu_abc123",
  "content": {
    "type": "code_execution_tool_result_error",
    "error_code": "execution_time_exceeded"
  }
}
```